**Is there a VM light enough for agents?**

*I like the idea of giving my Claude Agent SDK agents their own kernel, but regular VMs feel heavy and slow to start. Any slimmer option?*

Look at Firecracker, one of the VM options for isolating Claude Code and Agent SDK agents. It is designed for lightweight microVM isolation, meaning a pared-down virtual machine that still runs its own kernel.

Firecracker can boot a VM in under 125ms, with less than 5 MiB of memory overhead. It also strips away unnecessary device emulation to reduce the attack surface. That matters because the security of a VM depends heavily on its hypervisor and device emulation code. As with other VMs, the isolation is excellent only with correct setup.